"Common DCF Pitfalls to Avoid" is a five-item list in the valuation reference of the initiating-coverage skill in Anthropic's financial-services repository:

1. Double-counting growth: projecting high growth without corresponding investment in CapEx and net working capital.
2. Unrealistic terminal growth, which should not exceed long-term GDP growth.
3. Ignoring cyclicality: earnings of cyclical businesses should be normalized.
4. Wrong cash flow definition: unlevered free cash flow is used, not net income.
5. Inconsistent assumptions: the discount rate must match the cash flows, so unlevered FCF goes with WACC.